A restaurant reservation site uses PHP and Claude to answer guest questions. The developer wants only a few handlers: one for problems the Claude API reports, one for failing to reach it, and a final fallback. The Anthropic PHP SDK has a class for each in `Anthropic\Core\Exceptions`.

`APIStatusException` covers every error response and also error events sent inside a stream. `APIConnectionException` covers a connection failure before a response arrives, as well as a client timeout. `APIException` catches both kinds, so it belongs last, after the narrower classes.

That fallback has one gap: `APIException` does not catch a connection that drops in mid-stream. Such a drop raises the HTTP client's own exception or none at all. If the site streams answers, it needs separate handling for that case, including a check that a `message_stop` event arrived.